`x-request-id` holds the Claude API request ID whenever Claude is called through the OpenAI SDK compatibility layer, which lets an official OpenAI SDK work against the Claude API. The header is fully supported. It takes the place of `request-id`, so the same kind of identifier is found under the OpenAI header name on these calls. Code already written to capture `x-request-id` from OpenAI responses needs no new header name to capture the Claude API request ID.